**`Couldn't finish the checkout. Run with --debug.` in Claude Code**

Claude Code can show `Couldn't finish the checkout. Run with --debug.` for a plugin or a plugin marketplace. The cause is recorded in a debug log, which takes three steps to get. First, start a session that writes its debug log to a file:

```
claude --debug-file <path>
```

Next, open `/plugin` in that session and repeat the install or update that failed. Finally, read the log at the path you supplied to find the reason for the failure.